**Q: Why is my Claude Code session listed as something like "myhost-graceful-unicorn" at claude.ai/code? How does it decide on names?**

That is the last fallback. Claude Code chooses the title of a Remote Control session (a local session you can reach from claude.ai/code or the Claude app) in this order:

1. A name passed to `--name`, `--remote-control` or `/remote-control`
2. A title set with `/rename`
3. The last meaningful message in existing conversation history
4. An auto-generated name such as `myhost-graceful-unicorn`

In the generated name, `myhost` is your machine's hostname, or the prefix you set with `--remote-control-session-name-prefix`. To choose the title yourself, pass one at startup:

```bash
claude remote-control --name "My Project"
```

The VS Code extension's `/remote-control` command does not accept a name argument.